Two numbers come first when a small-business owner receives a stock buy list: how many dollars the purchases total, and how many items are about to run out. The detail then follows as items to order now, items to order soon, slow movers, and finally the items whose sales history is too short to judge. This layout is prescribed by inventory-planner, the skill in Anthropic's small-business plugin that works out what to reorder and when.